**I've seen plenty of AI-written boilerplate. Isn't policy-starter just Claude making up plausible policy language?**

The skill's instructions say the opposite. Policy-starter, in the ai-governance-legal plugin of Anthropic's claude-for-legal repository, lists as its first discipline: "Source from published model policies, not from invention."

It tells Claude to search for and read the ABA AI Toolkit, state bar guidance, ILTA's model policy, CLOC's templates, and peer-firm or peer-company policies that are public. Claude is then to cite what each of those says and adapt it, and not to "generate policy language out of thin air." The output includes a sources block, and it remains a draft that an attorney reviews before adoption.